Dana leads a small mobile app team and has a rule against building workflows around tools that are still in preview. Before she let her engineers rely on Anthropic's terminal coding agent, she wanted to know whether it had reached a general release and at which version that happened.

The Claude Code changelog marks the point clearly. Version 1.0.0 is the release in which Claude Code became generally available. The same release introduced two models, Sonnet 4 and Opus 4. For Dana, that makes 1.0.0 the dividing line: anything numbered 0.2.x came before general availability, and the 1.0 line starts with general availability and the arrival of Sonnet 4 and Opus 4 in the tool.